Ben's team writes its coding conventions in a CLAUDE.md file. He reviews changes in Claude Code with Sonnet 5.5 at medium effort, and he used to follow up with a separate request asking whether the code respected those conventions and what could be tidied.

The `/code-review` command now covers that ground in his setup. Claude Code 2.1.290, released on October 5, 2026, changed `/code-review` at medium effort to also report cleanup findings and CLAUDE.md conventions findings. The change applied to models without tuned review settings, a group that includes Opus 5.5 and Sonnet 5.5.

Both conditions matter: the effort level is medium, and the model is one without tuned review settings. Ben meets them with Sonnet 5.5, and so would a teammate on Opus 5.5. On 2.1.290 or later he runs `/code-review` once and reads those findings in the same report.